# Decision guide: one archive or separate files for a plugin upload?

`POST /v1/organizations/plugins`, part of the Plugins API for Claude Enterprise organizations, accepts plugin content in its `files[]` field in two forms. Both need an Enterprise Admin API key with the `write:plugins` scope. The examples use the Python SDK.

**Choose an archive** when your build already produces a `.zip` or `.plugin` file, or when your upload tool cannot set a path for each file. Send exactly one archive:

```python
client = anthropic.Anthropic()

with open("dist/sales-toolkit.zip", "rb") as archive:
    plugin = client.organization.plugins.create(
        files=[archive],
        release_notes="First release",
    )
print(plugin.id, plugin.served_version_id)
```

**Choose separate files** when you upload straight from a working directory and can control each multipart file name. That file name becomes the file's path inside the plugin. In Python, pass `(filename, file)` tuples:

```python
with (
    open(".claude-plugin/plugin.json", "rb") as manifest,
    open("skills/account-research/SKILL.md", "rb") as skill_md,
):
    plugin = client.organization.plugins.create(
        files=[
            (".claude-plugin/plugin.json", manifest),
            ("skills/account-research/SKILL.md", skill_md),
        ],
    )
```

The tuples matter because a bare file object is sent under its base name only. The manifest would arrive as `plugin.json`, and a manifest under that name alone is not found.

**The same in both cases:**

- `release_notes` is optional, with a limit of 5,000 characters. The text shows in claude.ai's version history and is returned on the version.
- Leaving out `marketplace_id` selects the library marketplace, created on first use. Otherwise pass an organization-owned `manual` marketplace.
- A request body over 200 MB returns `413`.
- The SDK can send a failed upload again by itself, so account for that before you automate uploads.